Two test machines have been running Claude Code sessions for a game studio's tools team, and Ingrid, the studio's systems administrator, has been asked to grow them into forty. The test machines were assembled quickly, and she wants to know what to tighten before the larger rollout.

Her task is deploying a Claude Code self-hosted environment to production. It concerns the runner fleet, meaning the machines that run the sessions, and involves three areas: hardening, egress (outbound network access), and git.

If the studio also uses the self-hosted Agent Proxy, which is in public beta, the proxy has a separate production list: runner registration, paths around the proxy, git and GitHub limits, and Kubernetes. Runners behind that proxy have concrete targets too. They run as a non-root user, trust the proxy's certificate authorities, and reach only what the runner egress rule allows. Ingrid plans the fleet work under hardening, egress, and git.